Curators at a museum refine audio-guide scripts with Claude Opus 5.6 in two ways: live in an editor, and in bulk through Message Batches. Both paths share one function that rewrites earlier turns, yet only the live editor reports a problem.

The quiet bulk job is not proof of clean history. When a `thinking` block is sent back to Claude Opus 5.6, the Claude API runs a prefix check, confirming that the `system` prompt, `tools`, and earlier messages are unchanged. A regular request that fails gets a "bound to a different conversation" 400 error by default. A Message Batches item that fails gets no error by default, and the API can drop the failing blocks instead.

The developer should fix the shared function so that conversations are append-only on both paths, rather than relying on batch errors to reveal the edits.